**Q: Will Claude Code make me sign in every time? And I already export `ANTHROPIC_API_KEY`, so does that bypass login automatically?**

Claude Code prompts you to log in on first use and then stores your login. With a Claude subscription or a Claude Console account, you follow the prompts and complete authentication in your browser.

Setting the variable isn't enough on its own. When the `ANTHROPIC_API_KEY` environment variable is set, Claude Code asks whether to use the key. If you approve it, Claude Code skips the login prompt. Both conditions matter: the variable must be set, and you must approve the key. To switch accounts or re-authenticate later, type `/login` inside the running session.